Two situations make a subagent depend on the client in a Claude Managed Agents (beta) multiagent session. In the first, the subagent has called a custom tool and the client has to supply the result. In the second, a tool call has stopped to wait for approval, either because its permission is `always_ask` or because its permission is `auto` and no determination came out of it. Both kinds of request are cross-posted from the subagent's thread to the primary thread, where the client sees them on the session stream.